The engineering manager of a clinic-booking app has three chores he keeps assigning by hand: a careful look at login changes, early feedback on unfinished work, and porting tagged fixes to an older branch.

Each fits a Claude Code cloud scheduled task (formerly a routine, in research preview) with a GitHub trigger and pull request filters, which are conditions that must all match before a session starts:

- **Auth module review**: base branch `main` and head branch contains `auth-provider`. Authentication pull requests go to a focused reviewer.
- **Drafts only**: is draft is `true`. The task runs while a pull request is still a draft.
- **Label-gated backport**: labels include `needs-backport`. The port-to-another-branch task triggers only when a maintainer tags the pull request.

He adds the triggers at claude.ai/code/routines, and the Claude GitHub App must be installed on the repository.